The claims in the mounted token file of an energy-bill explainer's pod on Azure Kubernetes Service (AKS) show no sign of Microsoft as issuer, and the developer suspects a broken setup. The wrong token was inspected. On the Entra Workload Identity path of Workload Identity Federation (WIF), Anthropic's federation rule never evaluates the projected file at `AZURE_FEDERATED_TOKEN_FILE`. It evaluates the Entra-issued token that the `client_credentials` exchange returns. Fetch that one from inside a pod labeled `azure.workload.identity/use: "true"` and decode it. Its claims are shaped like those of a managed identity token:

```json
{
  "iss": "https://login.microsoftonline.com/<TENANT_ID>/v2.0",
  "sub": "9f8e7d6c-1a2b-3c4d-5e6f-...",
  "aud": "<APP_ID>",
  "oid": "9f8e7d6c-1a2b-3c4d-5e6f-...",
  "tid": "<TENANT_ID>",
  "azp": "<IDENTITY_CLIENT_ID>",
  "ver": "2.0",
  "exp": 1775527120
}
```

`tid` is the tenant ID, and `<APP_ID>` is the client ID of the Claude API audience app registration.